**Describing a bucket's provider, owner and location**

To pin down an Amazon S3 bucket for customer-owned storage in the Enterprise Frontier Safeguards (EFS) beta, an Admin API registration states the provider, the owner and the location alongside the bucket's name. The provider is written as `aws`. The owner is the AWS account holding the bucket, given by its 12-digit ID. The location is an AWS region among those Anthropic supports, and a value that doesn't match where the bucket really is makes activation fail. These values go in `type`, `account_id` and `region` within `provider_config`.